Tineo, a travel-planning service with a Claude plugin, accepts plans in four ways. A user can add them directly, forward booking confirmations, connect a supported email account, or tell Claude or the Tineo assistant what to add or change. Whatever is added or changed goes into the Tineo itinerary, and reservations with travel providers stay as they are.